**Q: Our teams are split across AWS, Google and Microsoft clouds. I heard Claude Haiku 5.5 can be reached on all three as well as directly from Anthropic. True?**

That is true. Anthropic lists five places to use Claude Haiku 5.5: the Claude API, Claude Platform on AWS, Claude in Amazon Bedrock, Claude on Google Cloud and Claude in Microsoft Foundry. Your AWS teams therefore have two listed options, Claude Platform on AWS and Claude in Amazon Bedrock. One migration detail depends on the platform. On Claude Haiku 5.5, `computer_20250124` returns a 400 error, and Anthropic's replacement is `computer_toolset_20260801` on the Claude API and Google Cloud, or `computer_20251124` on Amazon Bedrock.